**Two ways to ask Claude for the same summary layout**

A team that wants summaries arranged under consistent headings can either describe the headings in instructions or show finished summaries that already use them. The August 2024 summarization guide in the Claude Cookbook tries both styles of prompt with `claude-sonnet-5-5` and remarks that examples could probably reproduce the formatted result that explicit instructions yield. Showing document–summary pairs is called multi-shot (or few-shot) prompting, while writing out the framework is called guided summarization.